Two edge cases of a tool use loop are already covered for Go developers on the Claude API. In the first, a response reaches the `max_tokens` limit partway through a tool call, and that cut-off call is not executed. In the second, a response stops with `pause_turn`, and the turn is resumed automatically. Both behaviors are built into the Go SDK's tool runner, `BetaToolRunner`, which is in beta.